`prompts/list` is a request that every Model Context Protocol (MCP) server declaring the `prompts` capability MUST answer under specification version 2026-07-28. The server responds with the set of prompts (prompt templates) currently available to the requesting client. That set MAY be empty, and it MAY change over time. It MUST NOT vary per connection, and it MUST NOT change as a side effect of other requests made on the connection.